Pointing a Claude API telemetry destination (an OpenTelemetry export target) at a different hostname or port can require a second field besides `endpoint_url`. If the destination's traces settings hold their own endpoint URL, the same request to the beta endpoint `POST /v1/organizations/telemetry_destinations/{destination_id}` has to replace it with a URL on the new hostname and port, or set it to `null`. The setting in question is `traces.endpoint_url`.